**I'd like to promise my team that pinning `claude-opus-4-7` means its behavior can never shift, even slightly. Safe to say?**

That overstates it. Pinning `claude-opus-4-7` fixes the weights of Claude Opus 4.7: for any Claude model ID, the underlying model stays constant for the ID's lifetime.

The systems that serve the model are a separate layer, and they can change over time. This serving infrastructure includes components such as the request router, safety classifiers and sampling logic. Occasionally an update there produces minor differences in observable behavior, with the ID and weights unchanged.

A claim you can stand behind is that the weights behind the pinned ID are fixed, while small behavior differences from infrastructure updates remain possible.